A volunteer tester, Oluwaseun, reports that the lighthouse quest in his sister's RPG Maker MZ game never finishes. He collects the lantern, returns to the keeper, and nothing happens. His sister knows the quest touches several maps but cannot see where the chain breaks.

For a problem that spans the game, oasis-b's Living World Kit Lite for RPG Maker plugin provides this command:

```
/trace
```

The listing says that `/trace` traces a switch, variable, item or quest through the whole RPG Maker game and finds why something does not happen. Those four kinds of target give her a choice: she could follow the lighthouse quest itself, the lantern item, or a switch or variable that the quest uses. Because the trace covers the whole game, it is not limited to the map where the tester noticed the failure.